# Code review: attaching an S3 bucket with the Python SDK

A teammate submitted this Admin API script for Enterprise Frontier Safeguards (EFS, beta). It should send a workspace's Sealed Safety Data, Transcripts and Safety Cases to an Amazon S3 bucket that the company owns.

```python
client = anthropic.Anthropic()

workspace = client.beta.organization.workspaces.update(
    "wrkspc_01JwQvzr7rXLA5AGx3HKfFUJ",
    inference_data_privacy={
        "safeguards_storage": {
            "type": "external",
            "external_storage_id": "estrg_01SDCCSbTxrXDpWc1phhtcfK",
        },
    },
    betas=["efs-2026-10-01"],
)
```

**Comment 1: human review.** If Anthropic Human Review is on, this call can fail with `human_review_on_with_external_storage`. The remedy belongs in the same request: add `"human_review": {"type": "disabled"}` inside `inference_data_privacy`.

**Comment 2: Transcripts and Safety Cases are missing.** `safeguards_storage` covers Sealed Safety Data. For the other two kinds of data, set `inference_data_privacy.transcripts_storage` to type `external`, using the ID given to `safeguards_storage`. The Claude Console labels this field **Safety Case and Transcript storage**. One request can carry both storage fields, and a failed check on either one makes Anthropic stop the entire request. An error code of `transcripts_storage_required` also means this field has to be included.

**Comment 3: activation order.** The script assumes that the bucket is already activated. If it isn't, or if the ID names no External Storage (Anthropic's record of a bucket) in this organization, expect `storage_not_attachable`. Correct the ID, or activate first and then resend:

```python
storage = client.beta.organization.external_storage.activate(
    "estrg_01SDCCSbTxrXDpWc1phhtcfK"
)
```

Take any other reason in that error's `message` to the Anthropic account team.

**Comment 4: timing.** A successful response doesn't end human review immediately. Turning it off can take up to 2 hours, and Anthropic's review team might still review the workspace's data during that period.